**`evaluated_at`: is that when the settings were last edited?**

*Our dashboard pulls Security posture results from the Compliance API and labels `evaluated_at` as "last modified". A reviewer says that label is wrong.*

Your reviewer is right. `GET /v1/compliance/organizations/{organization_id}/security_posture` evaluates every security control when you call it, and `evaluated_at` records the time of that evaluation. It describes the request you just made, not the history of any setting, so "evaluated at" or "checked at" is the accurate label.

```json
"evaluated_at": "2027-02-09T09:00:02.417305Z"
```

Don't read the timestamp as proof that every earlier edit is included, though. A change from the last few minutes might not show in the response yet.